`POST /v1/oauth/token` is the token-exchange endpoint of Workload Identity Federation for the Claude API. The Anthropic SDK posts the identity provider's JWT to it under the RFC 7523 `jwt-bearer` grant. Anthropic checks the JWT against the issuer's JWKS (the public keys that verify its signatures) and against the match conditions of the federation rule, the resource that binds an issuer to a service account. The endpoint then returns a short-lived `sk-ant-oat01-...` access token that acts on behalf of the rule's target service account. The response follows RFC 6749 §5.1.